When the same subtopic keeps being missed across sessions, the student can be sent to `/law-student:socratic-drill`; the template illustrates this with hearsay exceptions missed in 3 of the last 4 sessions. That comparison with prior sessions is one line of a longer summary, which also lists the score, what was missed, the two or three subtopics where errors clustered, the strong areas, and a study plan update with the next session date. The summary closes every session run by bar-prep-questions, a skill in the law-student plugin of Anthropic's claude-for-legal repository.